After a class answers a math check, the teacher needs to know whether several students share a single prior-grade gap and can go to the same next step, or whether their confusions about the current standard are scattered and call for separate handling. Two or three sentences per item address this in the teacher notes that Claude drafts under the `k12-check-for-understanding` skill in anthropics/k12-teacher-skills. According to that skill, two rows leading to the same next step is a sign that the data isn't working.